# Troubleshooting `Invalid token` (Code `124`) in the Zoom Cobrowse SDK

Zoom Cobrowse sessions authenticate with JWTs, signed tokens whose payload holds named fields called claims. When the Cobrowse SDK returns `Invalid token` with code `124`, the authorization reference in the partner-built Zoom plugin (part of Anthropic's knowledge-work-plugins repository) gives a starting point: validate the claim names first. According to the plugin, Cobrowse token validation is strict, and the names have to be used exactly.

**Does the payload say `user_identity`?** The plugin calls out this name specifically as the wrong one. The unique user identifier belongs in `user_id`.

**Do all six names match?** Compare the payload against this list:

- `user_id`, a string holding the unique user identifier
- `app_key`, a string holding your SDK Key
- `role_type`, a number that is 1 for a customer and 2 for an agent
- `user_name`, a string holding the display name
- `iat`, a number giving the issued-at timestamp
- `exp`, a number giving the expiration timestamp

**Has anything been added?** The plugin advises against including unrecognized custom claims. Its one exception applies when Zoom's documentation explicitly supports the claim for the SDK version you are using.

As an illustration, suppose a developer's payload contains `user_identity`, `app_key`, `role_type`, `user_name`, `iat` and `exp`, and the SDK answers with code `124`. Five of the names match the list and one does not. Following the plugin's advice, the developer's first change is to rename `user_identity` to `user_id` and generate a new token.